`claude-haiku-5-5` selects Claude Haiku 5.5, which holds both the lowest price and the top speed rating among Anthropic's current models. Input starts from $0.10 per million tokens and output from $0.50 per million tokens. Its intended jobs are high-volume and latency-sensitive, with routing, extraction and classification as typical examples. The Fastest rating is a comparison within the lineup only. The time a real request takes changes with prompt length, output length and thinking effort.